**Asked to log in every morning**

Several teachers tell Hannah, the school's IT coordinator, that Claude in Word and PowerPoint demands their Claude account each time they open the add-in or launch the browser.

For Claude for M365, this pattern probably means that the browser or device is not keeping the storage where the sign-in is held. A claude.ai sign-in normally lasts 27 to 30 days unless it ends sooner, for example through revocation. Hannah has five causes to check:

1. Third-party cookies or site data are blocked, in Office on the web.
2. The teacher uses Safari, in Office on the web.
3. The teacher works in a private window, in Office on the web.
4. A browser setting or policy clears site data on exit or uses temporary profiles.
5. On desktop, a virtual desktop discards the user profile, or cleanup deletes Office's add-in storage.